**Message Threads: Claude Code Users Compared with API Developers**

Anthropic's message threads feature, which sends only new messages on each turn of a conversation after the first request, reaches two groups in different ways: people working in Claude Code and developers writing their own requests.

*Turning it on.* For most Claude Code users, message threads are on by default. The word "most" matters, since the default does not extend to every Claude Code user. Developers calling the API themselves must opt in by including the `thread` parameter and the `message-threads-2026-08-12` beta header.

*Reported results.* The one performance number Anthropic published in its November 2, 2026 changelog entry belongs to Claude Code. There, requests of 500K to 1M tokens saw their median time to first token, the wait before the first part of a response arrives, fall by about 35%. Anthropic stated that figure for Claude Code requests in that size range. For long conversations and agent loops in general, it described smaller requests and a lower time to first token without attaching a percentage.

*Where it runs.* Developers can use the public beta on four platforms: the Claude API, Claude Platform on AWS, Claude Models on Google Cloud (Anthropic managed), and Claude in Microsoft Foundry.